**`requiredMinimumVersion` and `requiredMaximumVersion`**

These two Claude Code settings put bounds on which versions are allowed to start. `requiredMinimumVersion` makes Claude Code refuse to start when its version is older than the organization requires. `requiredMaximumVersion` makes it refuse to start when its version is newer than the organization allows. Both keys can be set only in managed settings, meaning the settings an organization deploys, and not in user, project or local settings files.